**Closing classes of the Ruby, Java, C# and PHP chains**

`Anthropic::Errors::APIStatusError` (Ruby), `AnthropicServiceException` (Java), `AnthropicApiException` (C#) and `APIStatusException` (PHP) are the base classes that end a Claude API error chain in those Anthropic SDKs. Two clauses precede each one: the not-found class for a 404 comes first and the rate-limit class for a 429 comes second. This chain shape does not apply to the Go and Rust SDKs.